**A service rejects requests after the credential was tightened**

When a service looks for its key in the request body and finds only a placeholder, it refuses the call. In Claude Managed Agents (beta), this follows from header-only injection on a vault environment variable credential, so check where the service reads the key before choosing it. Header-only remains the recommendation, since content the agent reads often ends up in bodies and a key there is more exposed. It does not reduce the hosts where code can use the key. The setting is `injection_location`, with this value:

```json
{"header": true, "body": false}
```